**How to set up a model eval, following Anthropic's "How to evaluate new models"**

Anthropic studied six teams that test new models on their own work and drew four practices from them. The steps below follow those practices, using the financial AI platform Rogo as the main example.

**1. Start from real work.** Choose real-world tasks, and grade them against the standard your own people are expected to meet. Rogo and the hedge fund Walleye Capital create tasks, reference answers, and rubrics with domain experts who do the job themselves.

Rogo's BigFinance Bench shows how detailed a rubric can be. Its 15,656 grading criteria came from 52 finance professionals, and 12 senior reviewers audited them independently. Tasks average 17 weighted criteria each, covering research quality, use of financial concepts, and analytical rigor as well as the final answer's accuracy. Rogo scores every step because that reveals more about actual performance. In the words of Rogo's Alex Wang, "A wrong answer with a clean derivation gets fixed in a minute, while a right answer with no derivation cannot be trusted and so cannot be used."

**2. Run every effort setting, and run them again for each new model.** Effort controls how much reasoning, checking, and exploring a model does before replying. Since higher effort often consumes more tokens, finding the right default for your work is how you weigh quality against cost.

**3. Record more than accuracy.** Score speed, cost, and consistency alongside it.

**4. Keep checking the eval itself.** The six teams treat this as a continuing practice.